The review guidelines in the `review-pr` command of anthropics/claude-cookbooks contain three rules. Actionable items get checkboxes so that authors can track progress. Feedback should be specific, with file:line references where possible. For Jupyter notebooks, it should reference code snippets instead of cell numbers. The command's template shows both styles of reference:

```
- [ ] `file.py:42` - Description of issue or required change
- [ ] `notebook.ipynb` (in cell with `some_code = ...`) - Description
```